**Q: Is per-turn effort switching a standard Claude feature now? I assumed I could ship it to every model and cloud we use.**

Not yet. Per-message effort is a beta feature of the Messages API. It lets you insert a `role: "system"` message with empty `content` and a new `output_config.effort`, which sets the effort level for later turns while the cached prefix keeps matching. Only select models accept it, and each platform has its own list. The Claude API supports ten models, Claude Platform on AWS eight, Amazon Bedrock (`bedrock-runtime`) six, Microsoft Foundry (hosted on Azure) five, and Amazon Bedrock three. Check each model and platform pair before shipping. An unsupported model such as Claude Fable 5 returns a 400 error, and every request needs the `mid-conversation-output-config-2026-07-01` beta value.